**When a Telegram bot for Claude Code doesn't answer a DM**

If a bot set up with Anthropic's Telegram plugin stays silent after a direct message, the check that the plugin's README recommends is how the Claude Code session was launched. The plugin's MCP server connects only when Claude Code has been restarted with the channel flag. The current session must be exited and a fresh one opened with `--channels`:

```sh
claude --channels plugin:telegram@claude-plugins-official
```